A university press runs Claude in two ways. Editors work in claude.ai under a Claude Enterprise organization, while a manuscript-tagging service calls the Claude API from a Claude Console organization. The developer asked to track token consumption assumes that two unrelated toolkits must be learned.

Two pieces of Claude Platform span both kinds of organization. Admin API keys and tokens are the credential that a program uses to manage either kind, and the Usage and Cost Analytics API reports token usage and cost for either kind.

So the press's tracker can rely on the same reporting API for both sides. The keys still differ by organization: only admins create a Console Admin API key, and an Enterprise Admin API key reaches just the APIs that its scopes cover. The developer gets the credential first and then calls the Usage and Cost Analytics API.